Machine-written product descriptions have started appearing on an outdoor gear retailer's site, and the content manager notices that some don't sound like the company at all. Anthropic's Enterprise AI Transformation Guide for Retail calls this area brand safety and content quality. It says AI-generated content, such as product descriptions, marketing and social media, should align with the brand's voice, values and quality standards. The guide lists four best practices. First, establish approval workflows for customer-facing AI outputs. Second, define brand voice guidelines and examples for AI training. Third, monitor for off-brand content or messaging inconsistencies. Fourth, implement quality scoring for AI-generated content. The content manager can set up each of these for the product pages.